**Can I plug Anthropic's published savings percentages straight into my Claude API cost forecast?**

Treat them as a starting point and measure your own workload. Anthropic's cost and quality figures for levers such as caching, effort and multimodel strategies use the list prices in effect when each test ran, and they drift as models and prices change.

Your traffic shifts them as well. Three factors matter: your escalation rate (for example, how often a smaller model consults an advisor model), how cleanly your tasks split into parts, and how long your transcripts get. The measuring method stays stable even when the numbers move: score real tasks from production and record cost per task next to each score.